The validation regex for `name`, the identifier field in a Claude Code plugin's `plugin.json` manifest, is given in the plugin-dev plugin's manifest reference as follows:

```javascript
/^[a-z][a-z0-9]*(-[a-z0-9]+)*$/
```

The pattern accepts a lowercase letter, then any lowercase letters or digits, then optional groups that each begin with a hyphen. The reference lists `api-tester`, `code-review` and `git-workflow-automation` as good names, and `API Tester`, `code_review`, `-git-workflow` and `test-` as bad ones.